**Q: I'm new to the Zoom plugin for Claude. Is there a file that says which OAuth scope each Zoom endpoint needs, and do the scope names follow a pattern?**

Yes. The plugin lives at `partner-built/zoom-plugin` in the GitHub repository anthropics/knowledge-work-plugins, and its OAuth skill includes `skills/oauth/references/granular-scopes.md`, which maps Zoom API endpoints to granular OAuth scopes.

For the Zoom Phone groups SMS Campaign, SMS Consent, Setting Templates, Settings, Shared Line Appearance and Shared Line Group, the names follow `phone:<action>:<resource>:<level>`. The action is `read`, `write`, `update` or `delete`, and every endpoint in those groups has both an `:admin` variant and a `:master` variant. For example, creating a shared line group is listed with `phone:write:shared_line_group:admin` and `phone:write:shared_line_group:master`.